**What does `output-300k-2026-03-24` do? Found it in code I inherited.**

*The previous owner of our Java service put this string in the Claude batch submission. We're planning a move to Claude Sonnet 5.6, so I want to know whether it still matters.*

It's a beta that raises the `max_tokens` cap to 300,000 for Message Batches on supported models. In the Claude Java SDK it's enabled on the outer `BatchCreateParams` builder from `com.anthropic.models.beta.messages.batches`, for batches sent through `client.beta().messages().batches()`:

```java
BatchCreateParams.builder()
    .addBeta("output-300k-2026-03-24")
```

It matters for your migration. Claude Sonnet 5.6 is not a supported model for this beta, and neither is Claude Opus 5.6. If any of your batch requests depend on the 300,000 cap, this beta won't provide it on either of those two models.